**Pointing at pasted images in a Claude Code prompt**

Working with pasted images in Claude Code changed in two ways on March 25, 2026, with version 2.1.83. For file operations, Claude could now refer to the path on disk of an image pasted from the clipboard. For writing prompts, each paste left a marker at the cursor so the image could be referenced by position; that marker was the `[Image #N]` chip.